**`fallbacks: "default"`, the scalar form**

`fallbacks: "default"` is one of two ways to write the Claude API's beta `fallbacks` parameter, which re-runs a declined request on another model. This scalar form requires `anthropic-beta: server-side-fallback-2026-07-01`. The array form, for example `[{"model": "claude-opus-4-8"}]`, is more lenient and works with `server-side-fallback-2026-06-01` or with `server-side-fallback-2026-07-01`. Any other value that begins with `server-side-fallback-` leads to a 400.